`SetExtraFields`, called on a params struct, sends an undocumented parameter in the JSON body of a Claude API request made with the Anthropic Go SDK. It is an alternative to the request option `option.WithJSONSet()`, which also targets the body but is supplied as an option, as in:

```go
option.WithJSONSet("data.last_name", "Doe")
```

A parameter that belongs in the query string is handled by a different option, `option.WithQuery()`.